**Q: We're a bank planning Claude agents on AWS. Does Anthropic suggest an order for rolling them out?**

It does. Chapter 6 of Anthropic's financial services guide to building autonomous AI agents sets out an implementation roadmap in three phases for deploying Claude-powered agents on AWS within financial institutions. Phase 1 is to prove value with a pilot, Phase 2 is to expand strategically, and Phase 3 is to scale across the enterprise. The guide says that implementing autonomous agents in financial services requires careful planning, and it names three things the planning has to address: regulatory requirements, risk management and operational resilience. The same chapter also covers realistic timelines and how to staff the team.